**Batch discount on Claude Opus 5: input only, or output too?**

Both. Batch API requests to Claude Opus 5 are 50% off on input and on output. The base prices are $5 per million input tokens and $25 per million output tokens (written $5 / MTok and $25 / MTok), so batch rates work out to $2.50 and $12.50 per million.

Take a workload of 10 million input tokens and 2 million output tokens. At base prices that is $50 for input plus $50 for output, or $100. Sent through the Batch API, the same tokens cost $25 plus $25, or $50. An output token on Claude Opus 5 costs five times as much as an input token under either pricing.